`OfWebFetch` and `OfWebSearch` are variants of `anthropic.BetaManagedAgentsAgentToolConfigParamsUnion`, the Go SDK's beta type for configuring one tool of the Claude Managed Agents agent toolset. Each variant points to a config struct with an `Enabled` field, and `anthropic.Bool(false)` disables that tool. The entries are collected in the toolset's `Configs` slice, one per tool being configured.

```go
Configs: []anthropic.BetaManagedAgentsAgentToolConfigParamsUnion{
    {OfWebFetch: &anthropic.BetaManagedAgentsWebFetchToolConfigParams{Enabled: anthropic.Bool(false)}},
    {OfWebSearch: &anthropic.BetaManagedAgentsWebSearchToolConfigParams{Enabled: anthropic.Bool(false)}},
},
```